A founder named Grace sells a project-tracking app with two Claude features: a short ticket summary she wants to include for everyone, and a heavy code-writing agent whose cost she wants users to carry. She needs to split the bill between her company and her customers.

Linked billing on the Claude Platform, introduced in beta on November 17, 2026, lets a third-party platform decide on each request whether the platform or the end customer pays. Because the choice is made per request, a platform can pass Claude API costs to customers or cover some features itself, by product or by instance. Grace can have her company pay for the summary requests and have the agent's requests billed to each linked customer's Claude Platform organization.